`AWS_WEB_IDENTITY_TOKEN_FILE` and `AWS_ROLE_ARN` make up the web identity source in the AWS default credential provider chain, used for IRSA and GitHub Actions. The chain includes ECS container credentials and the EC2 instance metadata service (IMDS) too. These are sources of AWS credentials for SigV4 authentication to Claude Platform on AWS, configured by a method the SDK supports. Confirm that the credentials work with this AWS CLI command:

```bash
aws sts get-caller-identity
```